**Our `claude_code.session.count` metric dipped. Are people using Cowork less, or could the telemetry have changed?**

It could be the telemetry. Claude Code 2.1.326 changed Cowork cloud sessions to hold an organization's OpenTelemetry export until the first turn. A session that is opened but never receives a message now sends nothing at all. The changelog notes the consequence: `claude_code.session.count` can fall. If your organization had Cowork cloud sessions that started and got no message, those stop appearing in the export from that version on, which can lower the count without any change in how many sessions people actually send messages in.